**Should I downgrade from Claude Opus 5.6 to get briefer answers?**

*My assumption is that a smaller model talks less. Our voice assistant needs two sentences per turn, tops.*

Before you swap models, change the prompt. When you prefer shorter responses from Claude, the recommended approach is prompt engineering: writing your instructions so that they steer the model toward the length you want. Current Claude models, Claude Opus 5.6 among them, give engaging responses that fit rich, human-like interactions, and a voice assistant may need less than that. Say so directly, with an instruction such as "Reply in no more than two sentences, because the answer is read aloud." You can try different wordings in the Claude Console at platform.claude.com until the replies come back at the right length.